Before a Windows app can mute audio or work with chat through the Zoom Meeting SDK, it needs that feature's controller, and it asks the meeting service (`IMeetingService`) for one. Audio comes from `GetMeetingAudioController()`, chat from `GetMeetingChatController()` and video from `GetMeetingVideoController()`. For audio the line reads:

```cpp
IMeetingAudioController* audioCtrl = meetingService->GetMeetingAudioController();
```

The Zoom plugin in Anthropic's knowledge-work-plugins repository presents this as the first of three steps for every feature and generalizes it as `meetingService->Get[Feature]Controller()`.